**One person or everyone: where to look when Okta logins to Claude fail**

The number of people who can't reach their Claude seats through Okta SSO tells an admin where to investigate. A couple of failures point to individual profiles, so check whether Login and Email hold different values under Directory → People → [User] → Profile. Failures across most or all SCIM-provisioned people point to the SCIM attribute mapping in the identity provider (IdP). Either pattern can be a form of the Okta SSO/SCIM email mismatch, seen in Enterprise plans and Console organizations that use SCIM.